An instructional coach is reviewing three versions of a geography lesson, one for each proficiency group. She wants to find the single big question that the whole lesson is built around and confirm that it is recorded in the lesson's data file.

In the `k12-lesson-differentiation` skill from Anthropic's k12-teacher-skills repository, the social studies mapping stores that question in `differentiation.json` under `shared.anchor_task`. For social studies, this key holds the lesson's essential or compelling question. The teacher's differentiation plan describes the essential question as preserved across tiers, so it is the same question for Groups A, B and C.

A similarly named key serves a different purpose. The `anchor_activity` block supplies the "If you finish early" task printed identically on every worksheet. The coach should read `shared.anchor_task` for the lesson's essential question.